**Q: Reviewing MCP tunnels on Claude Platform for our team. Which protections come from the design itself, and which part is our job?**

The architecture of MCP tunnels (a research preview on Claude Platform) gives you three strong defaults: connectivity is outbound-only, traffic is encrypted end to end, and IP addresses are validated.

Those defaults are only part of the picture. How secure the tunnel stack ends up being also depends on the way you configure it and run it day to day. Your side includes work such as requiring OAuth on each upstream MCP server, narrowing the proxy's `upstream.allowed_ips`, limiting what the proxy and cloudflared can reach on the network, rotating the server certificate and tunnel token, watching logs, and keeping images current.